Studying how people work with an AI model means examining real conversations, and Anthropic treats protecting user privacy as paramount in such research. When its researchers examined multi-turn Claude.ai conversations for signs of AI collaboration skills, they used Anthropic's privacy-preserving analysis tool, and the resulting analysis contained no personally identifiable information. That study was the AI Fluency Index, which Anthropic published on February 23, 2026.